**When the Entra portal refuses Claude Code's terminal redirect URI**

An admin who prepares an Enterprise Admin Console connection for Claude Code may find that the Microsoft Entra ID portal refuses the terminal's redirect address. The workaround is the app manifest, where the address can be entered as a redirect URI for a public client (mobile and desktop). The normal place for it is **Mobile and desktop applications**, on the application that Claude Desktop uses for the same sign-in, next to the Claude Desktop URI. The address to enter is:

```
http://127.0.0.1/gateway-sign-in/callback
```